# Support Reply: A C# Report Generator Moving to a Claude 4.7 Model

**The developer's message:** "Our C# service calls the Claude API to draft weekly reports. We switched from an earlier model generation to a Claude 4.7 model, and requests now fail with a 400 error. We use extended thinking with `BudgetTokens`, and we start the last assistant turn ourselves with the report heading so that the reply continues from it. What has to change?"

**The reply:**

Your upgrade crosses two version lines at once, so there are three things to fix.

Start with `BudgetTokens`. That is the C# and Go spelling of `budget_tokens` (Java and PHP write it `budgetTokens`). Claude 4.7 and later models answer it with a 400 error, which matches what you are seeing. Remove it from the request.

Next, replace the thinking setup. From Claude 4.6 onward, the configuration to use is adaptive thinking rather than extended thinking. If you want Claude to think more or less deeply about a report, adjust effort, which is the depth control on these models.

The heading trick is the third item. Writing the opening of the last assistant turn yourself is called a prefilled response. Prefilling that final turn is no longer supported starting with Claude 4.6 models, and Claude Mythos Preview doesn't support it either. You will need a different way to steer the report's opening.

For your team's notes, the thresholds are:

| Starting with | Change |
| --- | --- |
| Claude 4.6 | Move to adaptive thinking and control depth with effort |
| Claude 4.6 (and Claude Mythos Preview) | Prefilling the last assistant turn is unsupported |
| Claude 4.7 | `budget_tokens` returns a 400 error |